`block_binding` on Claude Haiku 5.5 requires adaptive thinking in the Claude API request:

```
thinking: {"type": "adaptive"}
```

The model also accepts `thinking: {"type": "disabled"}` at effort `high` or below, but sending that together with `block_binding` returns a 400. As a result, `drop_block`, the mode that drops thinking blocks whose preceding history was edited, is unavailable while thinking is disabled. An edited history then has to be handled by keeping the conversation append-only or by stripping thinking blocks from the edited turn on.